Fingerprints in Claude's cache diagnostics are the stored summaries that the Messages API looks up when a request passes `previous_message_id`, the `id` of an earlier response. They have limited retention and expire after a short period. For that reason, diagnostic comparisons should be run between closely spaced requests. Once too much time has passed, no stored fingerprint exists for the supplied ID, and the result is `previous_message_not_found`.